Checking for breaking API changes before an upgrade is the advice that the onboarding guide of Anthropic's re:Invent 2025 coding agent demo attaches to one dependency in particular. The guide, ONBOARDING.md in riv2025-long-horizon-coding-agent-demo, regards that package as early-stage software and names its version as the likeliest source of breakage. The package in question, which runs the agent loop, is `claude-agent-sdk`.